**What URL does the Owner enter for an MCP server behind our Claude Enterprise tunnel? And can one connector cover all our servers?**

One connector cannot cover them all: every MCP server needs one custom connector of its own. The URL is assembled from three parts. Start with the route name you gave the server in the tunnel stack, follow it with the tunnel domain shown on the tunnel's page, and finish with the server's path:

```
https://docs.abc123.tunnel.anthropic.com/mcp
```

In this example `docs` is the route name, `abc123.tunnel.anthropic.com` is the tunnel domain, and `/mcp` is the path. The server's internal address, such as `http://docs-mcp.example.corp:8080`, stays in the route definition and is not what the Owner types into claude.ai.